**Delivery modes: `events/poll`, `events/stream` and webhook**

The delivery modes of the Model Context Protocol (MCP) Events extension, defined in SEP-3415 (created 2026-10-05) for protocol revision `2026-07-28` and later, are poll, push and webhook. Poll uses `events/poll` and follows a request/response pattern. Push uses `events/stream`, a long-lived request over which events arrive as notifications. Modes are advertised separately for each event type, and none of the three is mandatory.